**Limiting what tool-use clearing removes**

You may want clearing skipped when it would free few tokens, certain tools' uses left alone, or tool inputs wiped too. The Claude API's beta Messages endpoint covers each case within the `clear_tool_uses_20250919` context management edit. A token floor goes in `clear_at_least`; below it, the context stays unmodified. Names of tools to preserve go in `exclude_tools`. Input clearing is `clear_tool_inputs`, either a boolean covering every input or an array of strings picking specific ones.

```json
{
  "type": "clear_tool_uses_20250919",
  "clear_at_least": {"type": "input_tokens", "value": 8000},
  "exclude_tools": ["lookup_order"],
  "clear_tool_inputs": false
}
```